**Q: For the τ-bench setup, I just paste my API key into the chat so Claude Code can put it in `.env`, right?**

No. The τ-bench setup guide in Anthropic's anthropics/cwc-workshops repository tells Claude Code not to ask for `ANTHROPIC_API_KEY` in chat and not to `echo`/`printf` it to a file, since that leaks it into the transcript. Claude Code is told to check programmatically instead:

```bash
python3 -c "import os; print('set' if os.environ.get('ANTHROPIC_API_KEY') else 'missing')"
```

On `set`, a small Python snippet reads the environment variable and replaces the placeholder in `.env`, never printing the value. On `missing`, the instruction is to copy `.env.example` to `.env` and tell you to edit that line yourself, without offering to read the key from any other location.